Thirty of eighty eval cases have finished for a Claude-based meeting-agenda drafter, the new prompt is ahead of the baseline, and the developer is tempted to announce a win in the team channel.

The Claude API eval hill-climbing loop (`/claude-api hillclimb`) holds that announcement back. A round's score is reported only once every case has landed, because a partial read can show a sign that flips when the batch finishes: the apparent gain may end as a loss, or the reverse.

If a number really has to be given mid-run, it is flagged as `N/total`, meaning cases landed out of the cases in the run. The developer would label the figure `30/80`, so that nobody takes it for the round's score, and then report properly after the last case.